About 6.4 million chat visits a year, set against more than 2.2 billion visits across all digital experiences, is the comparison Justin Wexler gave for a single airline to show that chat is a small part of the digital experience. He described that airline as one of the two largest in the world and said his company works with both. The company handling those chat visits is Netomi, where Wexler is President.